Lena's Claude prompt extracts a customer's main complaint from survey responses. A second model reviews those sentences, and she notices that it is also being asked about responses that contain no complaint at all.

Those cases can go to code. In an eval, a test that models take, a sentence field usually goes to an LLM judge, a second model that decides whether an answer is right, because correct wordings vary. An empty answer has no wording to vary. Claude Academy's Introduction to Evals course shows this with Meridian, a fictional consultancy: the `top_risk` field normally goes to the judge, but when a report names no risk, the expected answer is `null`, JSON's empty value, and code checks it with an exact match. Lena can record `null` as the expected answer for complaint-free responses and compare them in code.